Once a user completes in-app AWS sign-in in Claude Desktop on 3P with Amazon Bedrock, the sign-in page closes and the app holds on to the result. What it saves is the IAM Identity Center access token together with the refresh token, in encrypted form. The encryption relies on the secure storage that the operating system provides, which means DPAPI on a Windows device and Keychain on a Mac.